Calls to a payment vendor's API surged during a sale, and the shop's operations lead asks how close the surge came to the vendor's cap.

An ingress/egress graph is the answer that the claude-tag-oncall plugin for Claude Tag specifies for such a case. The plugin's charts reference defines it as a picture of traffic flowing in and out at a boundary, and a third-party API counts as one. Two markings bear on the lead's question. The graph marks the spike window, and it draws the quota or capacity limit as a labelled line where such a limit exists.

The reference explains the second marking by noting that headroom is usually the question being asked. With the vendor's quota drawn on the chart, the lead can read the distance between the surge and the cap.